Two weeks before a professional development day, a high school science department chair realizes that he has slides to show but nothing to put in his colleagues' hands. He starts drafting a handout of his own.

The AI Fluency for pK-12 Train the Trainer kit on Claude Academy already covers this need. It includes a learner workbook, which the facilitator hands to the teachers attending the session. The workbook is the piece meant for participants, and it comes alongside a ready-to-run workshop deck and a facilitator guide that lives in the deck's speaker notes. The course lesson Train the trainer kit lays out these materials and how to use them. The kit is intended for facilitators who have already built their own fluency, so the main course, AI Fluency for pK-12 Educators, comes first.